Desktop extension management on Claude Team and Enterprise plans gives administrators three ways to shape what members run in Claude Desktop: supply the extensions the organization builds, restrict members to an approved list, or turn extensions off. A desktop extension is a local MCP server that a member installs, and it runs on that member's own computer, where it can use files and tools. If administrators set no limits, each member chooses which extensions to install. Each control has limits of its own.